**Q: We already have a DLP server that our other tools report to. Can Claude Enterprise use that one too?**

It can, through inference hooks. Anthropic built the feature on an open, webhook-based protocol with a published schema, so an organization can extend its existing data loss prevention (DLP) program to Claude by pointing inference hooks at the same server its other tools already report to. Anthropic's August 5, 2026 announcement named Netskope, Palo Alto Networks, Proofpoint and Zscaler, and also an AI security server built in-house. That server then decides whether to allow or block prompts and tool call responses before they reach Claude. Inference hooks was released in beta for Claude Enterprise customers.